Kwame maintains lesson plans for a language school. Teachers pick a plan by its ID in a client app, and his server should send back that plan's text. Typos happen, so he also wants a clear failure when the ID does not exist.

A templated resource, which is a read-only Model Context Protocol (MCP) resource with a parameter in its URI, handles this. In the MCP Python SDK:

```python
@mcp.resource(
    "docs://documents/{doc_id}",
    mime_type="text/plain"
)
def fetch_doc(doc_id: str) -> str:
    if doc_id not in docs:
        raise ValueError(f"Doc with id {doc_id} not found")
    return docs[doc_id]
```

The SDK takes `doc_id` from the URI and passes it in. An ID missing from `docs` raises a `ValueError` naming that ID, while a known one returns `docs[doc_id]`, marked as `text/plain`.